# Comparing the denial events of a Claude apps gateway

Several Claude apps gateway audit events describe a rejected request. They differ in what was refused and in which fields an investigator gets.

| Event | Fields carried |
|---|---|
| `auth.denied` | Reason, client IP, request path |
| `access.denied` | Reason, client IP |
| `desktop_bootstrap.denied` | Reason, the user's identity |
| `admin.denied` | Reason, client IP, method, path |

No user identity exists at the moment of an `auth.denied` or `access.denied`, so neither names a person. Two `access.denied` reasons alter the fields. With `xff_unparseable`, the event adds the `X-Forwarded-For` entry that could not be read. With `client_ip_unknown`, the client IP is absent, because the connection had no peer address while an `access_control` list was set.

A refused Claude Desktop bootstrap fetch produces `desktop_bootstrap.denied`, whose reason is `not_configured`, `policy_not_opted_in`, or `no_policy_matched`.

Failed authentication to the admin API produces `admin.denied`, which never includes the key material presented. Its reason is `invalid_key` when the `x-api-key` header matches no configured key, `no_credentials` when neither that header nor `Authorization` was sent, and `bearer_rejected` when `Authorization` alone was sent and did not verify as a gateway session in `admin.admin_groups`.

Despite its prefix, `access.public_client` is not a denial, and the request behind it is served as usual. It logs the client IP of each process's first request from a public address while `access_control.allow_cidrs` is empty, as a signal of possible exposure to the public internet.